If a customer opens a chat by asking whether Acme covers two-wheelers or what number to call, Claude needs general company facts in its context. Anthropic's Python support example keeps those facts in one prompt piece, written separately from the pieces for other tasks so that it can be changed quickly during debugging. The piece serves the "Greeting and general guidance" task and is named `STATIC_GREETINGS_AND_GENERAL`, shown here with its about blurb shortened:

```python
STATIC_GREETINGS_AND_GENERAL = """
<static_context>
Acme Auto Insurance: Your Trusted Companion on the Road

About:
...

Acme Insurance offers the following products:
- Car insurance
- Electric car insurance
- Two-wheeler insurance

Business hours: Monday-Friday, 9 AM - 5 PM EST
Customer service number: 1-800-123-4567
</static_context>
"""
```